**Planning one Cloud Storage bucket per team and dozens of workspaces for EFS. Will the Console tell me if that's too many?**

It won't. Anthropic caps both the number of buckets and the number of workspaces for customer-owned storage in Enterprise Frontier Safeguards (EFS, currently in beta), the feature that keeps Sealed Safety Data in a bucket in your own cloud account. Exceeding either cap is a silent failure: data stops short of your bucket, and the Claude Console displays no error to alert you.

Because you want more than one bucket and many workspaces, bring the plan to your Anthropic account team first. Have that conversation before you select a bucket in the Console or attach one through the Admin API.